Which jobs should count as "our release job"? A developer at a bird-identification app needs an answer precise enough that only pushes to main in one GitHub repository get Claude access, with no stored key.

A workload identity federation rule in the Admin API states this in its `match` argument, shown here for the Python SDK:

```python
match={"audience": "https://api.anthropic.com",
       "claims": {"repository_id": "<repo-id>", "repository_owner_id": "<owner-id>",
                  "ref": "refs/heads/main", "event_name": "push"}}
```

The four claims fix the repository, its owner, the branch and the triggering event, and their values are strings. The GitHub Actions workflow has to request the audience `https://api.anthropic.com`. Claims are preferred over `subject_prefix` because GitHub writes the token's subject (`sub`) in several formats. Main needs branch protection, as any job started by a push to it matches. The argument goes to `client.beta.organization.federation.rules.create`, which accepts only an `org:admin` OAuth token.